A regional logistics company buys its AI access through Google Cloud. Its operations lead, Marta, wants her planners to have an ordinary back-and-forth conversation window in the same desktop program where the company's agent and coding tools already live, and she asks IT whether that is possible with their cloud setup.

As of June 22, 2026, it is, in beta. On that date Anthropic announced that the full Claude Desktop app was available on AWS, Google Cloud, and Microsoft Foundry. Organizations that use Claude Desktop through any of those three providers get chat as well as Claude Cowork and Claude Code, all in one desktop app. Because Marta's company reaches Claude Desktop through Google Cloud, it qualifies, and her planners can use chat in the same app that holds Cowork and Claude Code.